The Diagnostic Checklist in the Zoom plugin's Windows Video SDK guide has five checks for Zoom Video SDK callbacks that don't fire:

1. A message loop exists, with `PeekMessage` or `GetMessage` on the thread that calls `joinSession()`.
2. The loop is running, so log output added to it prints continuously.
3. The delegate, the object that receives callbacks, is registered.
4. All delegate methods are implemented.
5. The SDK is initialized, which the return value of `initialize()` shows.

The guide suggests this logging line:

```cpp
std::cout << "Processing messages..." << std::endl;
```